**Claude Team or Claude Enterprise for a nonprofit: questions and answers**

**Does default data handling differ between the plans?**
No. On both Team and Enterprise, donor, client and health data is by default not used for training. Only staff it's shared with can see it inside the organization, apart from limited admin routes such as the Primary Owner's organization-wide data export. Compliance with the laws that apply to the data rests with the nonprofit on either plan (see the Commercial Terms and the Data Processing Addendum).

**Which plan can take health and disability details?**
Only Enterprise offers the HIPAA-ready version of Claude. Without that version, staff leave health and disability details out, and they treat immigration status likewise.

**We're a clinic. Can we get a BAA on Team?**
No. A Business Associate Agreement (BAA) with Anthropic is required for protected health information (PHI) if you are a clinic or health plan, or handle health records for one. It is available with Enterprise's HIPAA-ready configuration and not on Team.

**Is Team useless to a HIPAA-covered organization?**
It still serves work that contains no PHI, such as board reports, grant writing, policies and de-identified program summaries. PHI must stay out entirely. When PHI is central to the work, contact Anthropic's sales team about Enterprise.

**Does the plan change how we prepare our AI use policy?**
It changes how the three-question staff check-in is distributed before drafting. The admin sends the anonymous form to all staff on Team and routes it through team leads on Enterprise. People get 3-4 days to respond. The check-in provides raw material for the policy and closes most of the gap between leadership's and staff's views of AI use.